**When a Claude for M365 conversation cannot be copied into storage**

A failed attempt by the browser to copy a conversation into storage makes Claude for M365 send Anthropic a usage event. On Windows, where Office runs the add-in in the Chromium-based WebView2 runtime, that event states the browser-rounded RAM of the device (8 GB, for example) and the script memory ceiling as a 1 GB band, ranging from under 1 GB up to 4 GB or more. Office on Mac uses a browser that is not built on Chromium, so there, as in any non-Chromium browser, both values read as unknown. These two values are the event's memory figures.